**Settings → Plugin (Host) for Claude Code in JetBrains Remote Development**

**Settings → Plugin (Host)** is the required route for installing the Claude Code plugin when working with JetBrains Remote Development. That route places the plugin on the remote host. In this kind of setup there are two machines, a local client and a remote host, and the Claude Code plugin belongs on the host, not on the local client machine.